**Why the chart still shows last week's numbers**

Tomasz runs sales operations and keeps a weekly status document in Claude. On Monday he notices that its pipeline chart hasn't moved, although the team closed several deals on Friday, and he wonders whether something broke.

Nothing is broken. His page was made with Claude Docs, the paid-plan feature for rich-text documents that a person writes together with Claude. In Claude Docs, Claude can pull data from connected tools into charts and diagrams right in the page, but what appears is a snapshot, not a live feed. The chart does not update on its own.

To get current figures, Tomasz asks Claude to refresh it, for example: "Pull fresh data from my connected tools and update the pipeline chart." He repeats that request whenever he needs the latest numbers, such as before each Monday meeting.